**Who runs the `bubblewrap` check on Linux**

The `bubblewrap` check confirms that this package starts on a Linux device or SSH host, as the Claude Desktop Code session sandbox requires:

```bash
bwrap --unshare-user --unshare-net --dev-bind / / /bin/true
echo $?
```

Run it while signed in as a user who runs sessions. Root is the wrong account, and switching to the session user with `su` or `sudo` is also ruled out. On machines where users' logins map to different SELinux users, repeat the check as one login of each mapping.